A LlamaIndex `ReActAgent`, as built with `verbose=True` in the Claude Cookbook "Multi-document agents" notebook (Python, published March 2, 2024, LLM set to Claude Opus 5.5), prints its reasoning loop in labeled steps. Thought states what the agent intends, Action names the tool, Action Input holds the arguments, and Observation shows the tool's result. Once the agent decides it needs no more tools, it prints a last Thought and then Answer. An abridged trace looks like this.

```text
Thought: I need to use a tool to help me answer the question.
Action: summary_tool
Action Input: {'input': 'Summarize the sports teams in Boston'}
Observation: ...
Thought: ...
Answer: ...
```